Early adopters reporting use cases and the first "this saved me an hour" moments are what an organization should expect in the opening month of a Claude Cowork rollout, according to Anthropic. The work listed for that month is to run a security review, pick two or three champion teams, install pre-built plugins and connect one or two core systems. In the guide "Deploying Claude across your organization," this Month 1 stage is called Evaluate.